An IT administrator, Claudia, deploys Claude Code across her company with a helper program configured centrally. After an update, the helper stopped seeing a value that employees had been setting in their own personal configuration.

The helper is a `policyHelper` in managed settings, the settings an organization controls. Claude Code 2.1.323 changed it so that it no longer takes environment variables from user settings files or from files passed with `--settings`.

There are two places left to supply what the helper needs: the `env` section of managed settings, or the shell that launches Claude Code. Claudia moves the value out of the employees' files and into managed `env`, where the `policyHelper` can still read it.